**Q: Will the API throw out a message that I send while the agent is busy? And if it's accepted, what does it do to pending calls?**

Generally it is accepted. A client of a Claude Managed Agents session with async tools (beta, header `managed-agents-2026-04-01`) can send a `user.message` event without waiting for the session to go idle. The API also accepts one at `requires_action`, although it still rejects a message in a few cases, so handle that outcome.

As for pending calls, a message is not a confirmation: it neither allows nor denies a call, whatever its text says. It also doesn't close a call or end a script, except after some stops.